Leila, a research software engineer, is used to telling Claude Code how hard to work on a problem before handing it a tricky refactor. Her lab now sends such tasks to Claude through Slack, and she has spent ten minutes hunting for the same dial, then asked the workspace admin to find it.

Neither of them will find one. In Claude Tag, Anthropic's Slack app, effort level is not configurable, and sessions run at the model's default effort. Most Claude Code settings from a user's machine have a channel-wide counterpart that an admin sets, but effort level is among the few without one. An effort level set on Leila's own computer doesn't carry over either, since the session runs in a sandbox that can't read her machine. That setting still applies when she runs Claude Code in her terminal.